**I often give Claude Code a list of several things to do. Is there a way to have something check that the whole list is done before it stops?**

Add a prompt-based hook on the `Stop` event in your settings file. This hook type sends a prompt and the hook's input data to a Claude model, which returns a JSON decision:

```json
{
  "hooks": {
    "Stop": [
      {
        "hooks": [
          {
            "type": "prompt",
            "prompt": "Check if all tasks are complete. If not, respond with {\"ok\": false, \"reason\": \"what remains to be done\"}."
          }
        ]
      }
    ]
  }
}
```

When requested tasks remain unfinished and the model returns `"ok": false`, Claude receives the `reason` and keeps working. If the response also sets `"impossible": true`, Claude Code allows the stop.